A university lab is halfway through a multi-year study of how one fixed language model answers moral dilemmas. Swapping in a newer model would spoil the comparison, yet the lab's survey harness now gets only errors from `claude-opus-4-20250514`.

The errors trace to June 15, 2026, when Claude Opus 4 and Claude Sonnet 4 (`claude-sonnet-4-20250514`) were retired and all Claude API requests to them began failing. The general recommendation was to upgrade, to Claude Opus 4.8 and Claude Sonnet 4.6 respectively, but that does not serve a study whose subject is the older model.

For researchers there was another route: they could request ongoing access through the External Researcher Access Program. Access had to be requested, so the lab's next step is to apply. The program is described at https://support.claude.com/en/articles/9125743-what-is-the-external-researcher-access-program.